**New to Claude Code. What kinds of tools does it have built in?**

The built-in tools generally fall into five categories:

- **File operations:** read files, edit code, create new files, rename and reorganize.
- **Search:** find files by pattern, search content with regex, explore codebases.
- **Execution:** run shell commands, start servers, run tests, use git.
- **Web:** search the web, fetch documentation, look up error messages.
- **Code intelligence:** see type errors and warnings after edits, jump to definitions, find references. This category requires code intelligence plugins.

Those five are the primary capabilities, not the full list. Claude Code also gives Claude tools for spawning subagents, which handle delegated work, for asking you questions, and for other orchestration tasks.